A telecom company's support assistant handles heavy traffic under a Priority Tier commitment. The developer's dashboard shows millions of tokens, yet the matching token cost reads zero, and he files it as a reporting bug.

The numbers are correct. In the Usage and Cost Analytics API (beta), requests served under a Priority Tier commitment appear on `GET /v1/organizations/analytics/usage` with `service_tier: "priority"`. On `GET /v1/organizations/analytics/cost`, those requests add zero token cost to both `amount` (cost after discounts, before credits) and `list_amount` (cost at list prices), because the commitment covers them.

The commitment fee itself is billed separately and isn't in this data. To track how much traffic the commitment serves, he can query the usage endpoint with `group_by[]=service_tier` and read the `priority` row. A total-spend figure needs the fee added from outside the API.